The stat tile (`.stat-tile`) is a component in the artifact style of Anthropic's Small Business plugin that shows the one number that matters, large. The figure goes in `.stat-figure`, which uses `--font-mono`, `--text-3xl` and `tabular-nums`. A `.stat-label` follows, then a plain-English `.stat-context` line. The style guide says the context line is what makes the tile useful. The USD amount in the example illustrates the shape and is not a default currency.

```html
<div class="stat-tile">
  <div class="stat-figure">USD 18,240</div>
  <div class="stat-label">Cash on hand</div>
  <p class="stat-context">About 11 weeks of runway at current burn.</p>
</div>
```